Marcus runs a slow dependency audit through a helper in Claude Code. Sometimes Claude decides to wait for the audit, and he would prefer that this particular job always stay out of the foreground. The helper is a custom subagent, defined in a Markdown file with YAML frontmatter, and the `background` field handles the case.

```yaml
---
name: dependency-auditor
description: Audits dependencies and reports outdated packages
background: true
---
```

With `background: true`, the subagent stays in the background even when Claude asks to wait for it. The field is optional and often unnecessary, because custom subagents that Claude spawns from the main conversation already start in the background by default. What Marcus gains by setting it is the override for those times when Claude requests to wait.